A weather-data service builds its changelog by grouping commits under their author's email address, and it wants the agent's work to appear as "Forecast Bot". The developer's stopgap is a script that rewrites authorship before each merge.

Two settings on the self-hosted Claude Managed Agents server replace that script. `git.commit_author_name` (`CMA_GIT__COMMIT_AUTHOR_NAME`) is the author name on the agent's commits and defaults to `Claude`. `git.commit_author_email` (`CMA_GIT__COMMIT_AUTHOR_EMAIL`) is the author email address and defaults to `noreply@anthropic.com`. They are set together, so the developer supplies both: `Forecast Bot` for the name and an address such as `forecast-bot@example.com` for the email.

With Docker Compose, the values go in `compose.config.yaml`. The change applies after `docker compose restart cma-server`, and `docker compose ps cma-server` should then show `healthy`, because the restart succeeds even if the server can't start.